**Am I right that the Survey Management endpoints in the Zoom Accounts API are all GET calls?**

Yes. The Survey Management tag has four operations in the Accounts reference of the Zoom plugin's rest-api skill (Anthropic's knowledge-work-plugins repository), and each one uses `GET`. Calling `/surveys` gets surveys (`getAccountSurveys`). The other three take a `{surveyId}`: `/surveys/{surveyId}` gets survey info (`getSurveyInfo`), `/surveys/{surveyId}/answers` gets survey answers (`getSurveyAnswers`), and `/surveys/{surveyId}/instances` gets survey instances (`getSurveyInstancesInfo`). No `POST`, `PATCH` or `DELETE` operation is listed for this tag. As with the rest of the Accounts API, the paths are relative to the base URL `https://api.zoom.us/v2`.